Lucía, a data engineer at a hotel group, is loading Claude project events and custom role changes into one warehouse table. She began writing a separate parser per event and noticed that she was repeating the same columns.

The Claude project activities (such as `claude_project_viewed`) and RBAC (role-based access control) role activities (such as `rbac_role_created`) returned by the Claude Compliance API at `GET /v1/compliance/activities` share a set of fields. Each includes an `actor`, which is one of several kinds, such as APIActor, UserActor or UnauthenticatedUserActor. Each also has the optional fields `type`, `id`, `created_at`, `organization_id` and `organization_uuid`, and the two organization fields can be null.

She defines those six as common columns, marks only `actor` as required, and keeps type-specific fields such as `claude_project_id` or `role_id` in separate columns.